**Autocomplete isn't helping me much. What are the struct names for Claude's context-management edits in the Anthropic Go SDK, and where do they get listed?**

Look for three names, all on the beta side of the SDK. `BetaCompact20260112EditParam` is compaction, `BetaClearToolUses20250919EditParam` clears old tool results, and `BetaClearThinking20251015EditParam` is the clearing edit for thinking. Whichever you choose goes into the `Edits` slice of `anthropic.BetaContextManagementConfigParam`, which is assigned to `ContextManagement` on `anthropic.BetaMessageNewParams`:

```go
ContextManagement: anthropic.BetaContextManagementConfigParam{
    Edits: []anthropic.BetaContextManagementConfigEditUnionParam{
        {OfCompact20260112: &anthropic.BetaCompact20260112EditParam{}},
    },
},
```

Send the request with `client.Beta.Messages.New`. Compaction needs the `compact-2026-01-12` beta, while both clearing edits need `context-management-2025-06-27`.